# What null means in organization settings updates (Claude Compliance API)

The Claude Compliance API lists an organization's activities at `GET /v1/compliance/activities`. One kind of activity, `ClaudeOrganizationSettingsUpdated`, reports changes to organization settings. It carries an `updates` array, and each entry names one changed setting in `type`. The value before the change is in `previous_value` and the value after it is in `current_value`. Both value fields are optional, and both can be null.

A null `previous_value` is read according to the update type, because its stated meaning differs from setting to setting. Four types show the range.

For `connector_requests_opted_in`, the setting is the organization's opt-in to connector requests, which lets members ask the organization's owners to add a connector. Null before the change says that the organization had never opted in or out.

With `product_feedback_enabled`, the boolean controls whether members can share product feedback with Anthropic. Here a null `previous_value` says that the setting had not been set for the organization.

The type `claude_duet_proactive_usage_credits_enabled` concerns Claude Duet's scheduled morning briefs and check-ins, and whether they may use usage credits when a member is at a usage limit. Its null also means "not set", with the added meaning that the organization's default applied at that point.

Finally, `artifact_listed_by_default_since` holds a date-time string rather than a boolean. It marks the time from which artifacts shared across the organization are listed by default, and a null `previous_value` means that no time had been set yet.

A reader who sees `"previous_value": null` and `"current_value": true` on a `product_feedback_enabled` entry should describe it as a move from "not set" to on. Reporting it as a move from off to on would claim that an explicit false value existed.